Counting the words in each question is how a beekeeping advice app guesses its difficulty: long messages get a large reasoning allowance, short ones a small one. The guess fails often, since "Why did my colony swarm?" is brief and hard.

Adaptive thinking on the Claude API removes the need for that heuristic. In this mode Claude itself works out, dynamically, when to think and how much. It is the recommended mode for Claude 4.6+ models, and Java code for Fable / Mythos 5/5.1/5.2, Opus 4.6+ and Sonnet 4.6+ should pick `ThinkingConfigAdaptive` instead of a fixed `budgetTokens` number.

```java
MessageCreateParams params = MessageCreateParams.builder()
    .model("claude-opus-5-6")
    .maxTokens(16000L)
    .thinking(ThinkingConfigAdaptive.builder().build())
    .addUserMessage("Why did my colony swarm?")
    .build();
```

The fixed budget is deprecated on Opus 4.6 and Sonnet 4.6 and gets a 400 on the other models listed. Models older than 4.6 still use it.